What worries Fatima, a communications director at a museum, is handing off a press draft, going into a two-hour meeting, and finding that a choice was made without her. Anthropic's July 7, 2026 announcement of Claude Cowork on mobile and web speaks to that concern. Cowork is the product where Claude carries out a task the user hands over. Anthropic says that when Claude reaches a call only the user can make, it asks, and the question reaches the user's phone. The user can redirect a draft mid-meeting, and Claude keeps going on the corrected path. According to Anthropic, "Nothing ships until you’ve reviewed and approved it." On that account, Fatima answers the question from her phone, adjusts the direction, and approves the result afterward.